Beta headers on Claude Platform open access to experimental features and new model capabilities before those become part of the standard API. `fast-mode-2026-02-01` is one of them. It belongs to fast mode, the faster inference setting, and it is required in Messages API requests that use fast mode with Claude Opus 5, a model for which the feature is in research preview.